Parallel Search, a plugin in the Claude marketplace, goes beyond general web search in two ways its listing mentions: it can search specialized sources, and it can set up web monitoring to track changes over time. Monitoring has two conditions attached. It requires sign-in, and each scheduled monitor run is billed.